`_update_session_memory`, in the Claude Cookbook's Python instant compaction class, refreshes an existing conversation summary. It sends only messages added since the last summary, then one user message holding the compaction instructions (`SESSION_MEMORY_PROMPT`), the current memory and a request for the entire updated memory. The call skips prompt caching; passing `add_cache_control(self.messages)`, which marks the last user message with `cache_control`, in place of `new_messages` enables it.

```python
compaction_update_messages = [
    {
        "role": "user",
        "content": SESSION_MEMORY_PROMPT
        + f"""There is an existing session memory: {self.session_memory}. Return the entire session memory with updates to reflect new messages.""",
    }
]
response = client.messages.create(
    model=MODEL,  # "claude-sonnet-4-6"
    max_tokens=5000,
    system=self.system_message,
    messages=new_messages + compaction_update_messages,
)
```